An agent asked to run a build script and then act through a third party's tooling uses two separate mechanisms. The build script is a shell command, so Claude runs it in the sandbox with the built-in Bash tool. The third party's tooling belongs to an external tool provider, so the connection goes through an MCP server. Claude Managed Agents, which is in beta, supports both.